**Q: My script treats both Claude Code Review spend limits in the Compliance API as dollar amounts, and the monthly one looks a hundred times too big. Bug?**

The two fields in the `claude_code_review_config_updated` activity (`GET /v1/compliance/activities`) use different units and types. `per_review_limit_usd` is a string holding the per-review spend limit in USD. `repo_monthly_limit_usd_cents` is a number holding the default monthly Code Review spend limit in US cents, so divide it by 100 to get dollars: a value of 5000 is $50.

That monthly figure is a default that applies to each repository without its own limit. When no default is set, `repo_monthly_limit_usd_cents` is absent from the activity.